To put paid advertising next to the sales it claims to drive, Anthropic's small-business plugin reads last week's ad spend, results and cost per result from TikTok Ads, if connected. The same snapshot can show the date and amount of the next payroll run from Gusto, the week's card spend and account balance from Ramp, and last week's card spend and receipt-less expenses from Expensify, each only where connected. Ramp and Expensify are read-only. All of this is done by the business-pulse skill.